A buyer at a machine shop needs bids on a bracket and finds that the drawing in the plant's document library shows one revision while the ERP item master shows another. She wonders whether to send the request anyway and sort it out later. The supplier-quote-request skill in the Claude for Manufacturing plugin, in the anthropics/claude-plugins-official repository, treats this mismatch as a hard stop and calls it "the failure mode this skill exists to prevent." The skill blocks rather than warns, and the stop cannot be overridden in conversation; it needs its owner at the plant. The next week she sources a standard catalogue item that has no drawing at all. For a commodity or catalogue item, the skill tells Claude to switch to a specification-based request, because an absent drawing for such a part is not a reason to block.